A counsel at a hotel group wants the procurement team and the wider operations channel to see what legal found in a linen supplier's contract. A privileged header at the top seems like enough to her. The vendor-agreement-review skill in Anthropic's commercial-legal plugin (repository anthropics/claude-for-legal) treats the header alone as insufficient when a destination looks outside the privilege circle, the group within which the protection holds. In that case Claude is to flag the destination and offer (a) the privileged version for legal only, (b) a sanitized version for the broader channel, or (c) both. The skill's warning reads: "don't silently apply a privileged header and then help paste it somewhere the header won't protect it." The canonical rule is at `## Shared guardrails → Destination check` in the plugin's CLAUDE.md.